Lucía manages a ceramics studio and wants to post eight photos from a student exhibition on Telegram, along with a document listing the pieces. Two photographers took the pictures. She has to work out which image comes first, what each caption says, and whether she may use every shot.

The skill that fits is `telegram-media-post-brief`, part of the Telegram Posts Skills - Automations.app plugin on the Claude marketplace. It prepares briefs, or plans, for Telegram image, document, media-album or attachment posts. Lucía's photos form a media album, and her list of pieces is a document. The brief covers clear captions, asset order, accessible context, rights, and safe attachment handling. Asset order answers her question about sequence, rights covers the use of the two photographers' pictures, and safe attachment handling applies to the file she shares.